Three people at a climbing-gym software startup disagree about how to begin an agent that updates class listings on partner websites. One wants to write the call-handling loop from scratch; the others suspect something ready-made exists.

For Claude Platform's browser use tool (`browser_toolset_20260801`), the suggested start is the SDK toolsets. The Python and TypeScript SDKs each include a browser toolset class, which is in beta. A partner's integration is another place to begin.

Writing the loop by hand is possible too. In that case the startup's code receives Claude's member `tool_use` blocks, such as `navigate` or `read_page`, runs them against its browser automation, and returns a `tool_result` for each. The beta label belongs to the SDK class; the browser use tool itself is stable. The tool is a client toolset, so browser actions never run on Anthropic's side.